# Self-test: constructor arguments in Anthropic's SDK clients for Amazon Bedrock

Fill each blank, then compare with the key. All items concern Claude on Bedrock's `bedrock-runtime` endpoint. A bearer token is a credential that replaces AWS credentials.

1. Python, bearer token: `AnthropicBedrock(____="your-bearer-token", aws_region="us-west-2")`
2. TypeScript, bearer token: `new AnthropicBedrock({ ____: "your-bearer-token", ____: "us-west-2" })`
3. C#: which type carries the token into `new AnthropicBedrockClient(...)`?
4. Go: which `aws.Config` field holds the token provider?
5. PHP, AWS credentials: name the four arguments of `Bedrock\Client::withCredentials`.
6. Ruby: what must `Anthropic::BedrockClient.new` be given?
7. PHP and Ruby: how is the token limit spelled, and where is the reply text?

**Key**

1. The answer is `api_key`. After `from anthropic import AnthropicBedrock`, the call is `client.messages.create(model="us.anthropic.claude-opus-4-6-v1", max_tokens=1024, messages=[{"role": "user", "content": "Hello!"}])`. Claude Opus 4.6, like all models numbered 4.6 or lower, calls for the last major SDK version before API version `2026-10-21`: `pip install -U "anthropic[bedrock]<2"`.
2. The blanks are `apiKey` and `awsRegion`. The class is the default import from `"@anthropic-ai/bedrock-sdk"`, and requests use `await client.messages.create({ model, max_tokens, messages })`.
3. It is `AnthropicBedrockApiTokenCredentials`, with `BearerToken = "your-bearer-token"` and `Region = "us-west-2"`. The request follows as `await client.Messages.Create(new MessageCreateParams { ... })`.
4. The field is `BearerAuthTokenProvider`, set alongside `Region`.
5. They are `accessKeyId`, `secretAccessKey`, `region` and `securityToken`, the last of which takes the AWS session token.
6. Nothing is required, as it can be called without arguments.
7. PHP's `messages->create` takes `maxTokens` and yields `$message->content[0]->text`. Ruby's `messages.create` takes `max_tokens` and yields `message.content.first.text`.